**JavaScript sandbox for model-written code in an MCP host: what are my options?**

Deno and `isolated-vm` are the example runtimes for JavaScript in MCP programmatic tool calling, the pattern where the model writes a script that calls MCP tools and the host runs it in a sandbox. The host side for these is Rust, Node or a CLI. Both are built on V8 and offer fine-grained permissions, and you can turn every permission off for a full lockdown.

Denying network access doesn't stop tool calls, because the host intercepts them over an in-process or stdio channel. Treat both runtimes as examples rather than endorsements, and check their maturity for your own use case.